**Before the first session with memory on a self-hosted environment**

You have prepared `/mnt/memory` on your host, started a worker, and want to create a Claude Managed Agents session that lists memory stores in `resources`. One requirement sits on the API side rather than on the host: the feature is still in beta, and the requests must opt in to it with a beta header. For memory stores in self-hosted sandboxes, the required header value is `managed-agents-2026-04-01`.